Nearly identical scores with a feature on and with it off disqualify an eval for improving that feature. Take a Claude-powered agent that is supposed to read a particular file: if removing that step hardly lowers the result, the eval is not measuring the step, and refinements to it will never register. Finding this out takes a re-run with the mechanism disabled, done while choosing which eval or slice to hill-climb on. That disable-and-compare run is an ablation.